On one laptop the podcast show-notes generator works, and on a colleague's newly set up laptop the same commit gets a 400 error back from Amazon Bedrock. Both call `global.anthropic.claude-opus-4-6-v1` on the `bedrock-runtime` endpoint through an Anthropic client SDK, but the colleague installed the newest release.

That difference can explain the failure. The latest version of the Anthropic SDK sends API version `2026-10-21` by default, and it does so through Bedrock too. Claude models numbered 4.6 or lower on `bedrock-runtime`, Claude Opus 4.6 among them, don't support `2026-10-21` on Bedrock, so requests that carry it can return a 400 error.

The team should keep the SDK at the version that the working laptop already runs. It should also pin that version wherever the SDK gets installed, so that a later install on another machine or build server doesn't upgrade it.